**Are message threads opt-in for the Claude SDK tool runner, and do they change anything about schema mismatches?**

They aren't opt-in. Wherever message threads are available, the tool runner (beta) uses one by default. Running without a thread is also possible.

As for mismatches: in the rare case that Claude's output doesn't match its schema, some streams in a thread end with an API error. Your handling should therefore cover that error in addition to checking the final message for the stop reason `schema_enforcement_failed`, which models later than Claude 5.5 can report for a mismatch.